**Layout declarations in `.claude-button`**

`.claude-button` arranges the logo and words of the sign-in and Linked billing buttons in Claude Platform OAuth (beta) as an inline flex container, with the contents centered in both directions. It also sets the box model and the cursor. A companion rule gives the logo SVG `flex: none`. The excerpt shows only these declarations.

```css
.claude-button {
  display: inline-flex;
  align-items: center;
  justify-content: center;
  box-sizing: border-box;
  cursor: pointer;
}
.claude-button svg {
  flex: none;
}
```